**`dbhub.toml` for a read-only Claude Agent SDK database agent**

`dbhub.toml` is the configuration file for DBHub, the MCP server that gives a Claude Agent SDK agent access to Postgres. Create it next to the script. Its `[[sources]]` block defines a database named `production` whose `dsn` is `${DATABASE_URL}`, resolved from the process environment. Its `[[tools]]` block attaches `execute_sql` to that database and sets `readonly = true`, so writes are rejected.

```toml
[[sources]]
id = "production"
dsn = "${DATABASE_URL}"

[[tools]]
name = "execute_sql"
source = "production"
readonly = true
```